`low` and `medium` are the effort levels where unfinished turns are more common on Claude Fable 5.2. Picture a multistep refactor in which the reply covers some files and then closes with a list of what is left, or with an offer to keep going. Halting at a routine obstacle is a third version of the same pattern. Claude Fable 5.2 sometimes ends a turn in these ways on long, multistep tasks before the work is done.